**`nested: inherit` and `nested: bypass` in Claude Approvals**

The `nested` key controls how a parent `.claude/approvals.yml` relates to policy files in subdirectories. In Claude Approvals the nearest policy file decides, and it is allowed to ask for less than the root policy file. Rules above it that are marked `nested: inherit` still count. A parent policy file can also bypass the nearer one with `nested: bypass`. The starter policy marks its `.claude` rule this way:

```yaml
paths: ["**/.claude/**"]
nested: inherit
```